**Grouping Cowork events by the prompt that caused them**

*Q: One user message in Cowork seems to produce a pile of events in our OpenTelemetry backend. How can I tell which ones belong together?*

Use the `prompt.id` attribute. A single prompt may lead Cowork to make multiple API calls and run several tools, and each event produced while processing that prompt carries the same `prompt.id`, a UUID v4 identifier.

Take the value from one event, then filter your events on that specific `prompt.id` to trace all the activity the prompt triggered. It differs from `session.id`, which identifies the whole session rather than one prompt.